**If a single response contains three tool calls, do I append three user messages, one per result?**

Append one. In a manual tool loop with the Anthropic Go SDK, every tool result for a given response goes back to the Claude Messages API in the same user turn. Gather them in a slice while walking the content, then spread it into `NewUserMessage`, which is variadic:

```go
toolResults := []anthropic.ContentBlockParamUnion{}
for _, block := range resp.Content {
    if _, ok := block.AsAny().(anthropic.ToolUseBlock); ok {
        result := "5" // your tool's output
        toolResults = append(toolResults,
            anthropic.NewToolResultBlock(block.ID, result, false))
    }
}
messages = append(messages, anthropic.NewUserMessage(toolResults...))
```

The append to `messages` sits outside the inner loop. If the slice is empty, break instead of sending it.